**Customizing the Claude Small Business plugin**

The Small Business plugin, available on Claude's Pro, Max, Ultra, Team and Enterprise plans, ships with skill defaults written for a typical small business. To tailor them, start a new conversation and type:

```
Customize the "small-business" plugin for me based on my company.
```

Claude asks what the business does, who works there and what's hardest right now, then rewrites the defaults. The result appears as a file card, and selecting **Save plugin** adds it to the account. From then on, the skills carry the business's industry, team size, priorities and preferences.